The script of a dynamic workflow is an artifact: you can read it, save it, edit it and re-run it. Claude writes this JavaScript orchestration script, and the Claude Code runtime (v2.1.154 or later, bundled with `claude-agent-sdk` 0.2.90 and up) stores it as a file under the session's directory in `~/.claude/projects/`. The price of a workflow is tokens, because it spawns many subagents and so uses meaningfully more than a single-agent session.